A Python script can learn the status of a bucket used for Enterprise Frontier Safeguards (EFS) customer-owned storage, a Claude Platform beta, with one Admin API call. Anthropic keeps a record of each registered bucket, called an External Storage, and the status is that record's `status.type`. Fetch the record by ID, here `estrg_01SDCCSbTxrXDpWc1phhtcfK`, with the `retrieve` method of `client.beta.organization.external_storage`:

```python
client = anthropic.Anthropic()

storage = client.beta.organization.external_storage.retrieve(
    "estrg_01SDCCSbTxrXDpWc1phhtcfK"
)
print(storage.status.type)
```